Conversation history sent to Claude Fable 5.2 has to stay append-only, because the API's prefix check returns a 400 error when content ahead of a thinking block has been altered. Two beta features help with this. Mid-conversation tool changes add or remove tools without an edit to `tools`. The other feature swaps older turns for a summary at a moment that you choose. It is called compaction on demand, and Claude Fable 5.2 requests enable it with the beta header `compact-2026-09-04`.